A boat marina group onboards each new harbor with a Go tool that creates an agent through `client.Beta.Agents.New()`. During review, a teammate worries that automatic retries could leave a harbor with two identical agents and proposes turning retries off everywhere.

That step isn't needed for duplicate protection. The Anthropic Go SDK treats some create methods, this one among them, more cautiously than methods like `client.Messages.New()`. It retries them in exactly two situations: the API answered 429 Too Many Requests, or the SDK failed to connect and the request never left. The API has processed nothing in either case, so trying again can't produce a second resource.

All other errors return to the caller without a retry. After a server error, or a drop or timeout following the send, check whether the agent exists before calling again.